# Worked example: a patient detail in a Claude Tag channel

A clinic's engineering team uses Claude Tag, the Claude app that works in Slack channels, in the public channel `#eng-support`. Claude Tag isn't covered by Anthropic's Business Associate Agreement, so the clinic bans protected health information (PHI) there. One morning a staff member pastes patient information into a thread that Claude is working in.

The staff member deletes the message and assumes the matter is closed. It isn't. Anthropic stores a transcript of each conversation Claude works in, containing everything Claude read, alongside the memory notes Claude keeps per channel. Removing a message from Slack doesn't remove it from a transcript that already has it.

The clinic reports the event to its HIPAA privacy officer and starts its incident process. Reporting and deleting the Slack message would apply equally in any public channel of the connected workspace, or in a private channel Claude had been invited to.

Because Claude is turned on in `#eng-support`, an Owner acts immediately. Under **Claude's access**, on the **Channels** tab, the Owner opens the channel's page, finds that its **⋯** menu lists **Remove this scope**, and chooses it. The channel's transcripts and memory are deleted. Workspace notes saved from a public channel live with the workspace and aren't deleted by that action, so the Owner checks the workspace's memory files separately.

Some retained data lies beyond the admin controls, including the workspace's stored memory and any transcript in a different channel whose session found the message through search. The clinic emails privacy@anthropic.com to request its deletion, naming the workspace, the channel `#eng-support`, and the time of the message.